To give a Claude Platform on AWS client its API key in code rather than through the `ANTHROPIC_AWS_API_KEY` environment variable, set an option at client creation. Its base name is `api_key`, and each Anthropic SDK language has its own form:

| SDK language | Option |
| --- | --- |
| Python | `api_key` |
| TypeScript, PHP | `apiKey` |
| Go | `APIKey` |
| Java | `.apiKey()` |
| C# | `AwsClientOptions.ApiKey` |
| Rust | `Auth::ApiKey` |

A key created in the standard Claude Console for first-party access won't work here.